**Worked example: retiring a finished project's channel from Claude Tag**

A Claude Enterprise organization has wrapped up a project, and its administrator wants to clear the project's Slack channel from Claude Tag. She uses the Claude Tag API, which is open to Claude Enterprise organizations alone and, being in beta, has the header `experimental-claude-tag-2026-10-21`.

Because a removal is permanent, she begins with an inventory. In claude.ai she inspects the channel, since its own lists of plugins, skills, and channel managers aren't visible through the API yet will be deleted. The channel has a Bundle attached. Its attachment will be dropped together with the stored settings, but the Bundle and its contents will remain.

She then considers activity. The channel's routines (its scheduled tasks), published artifacts, and memory, which Claude carries between sessions, are all due for deletion. Sessions and their transcripts go too, even ones still running. The team wants a few transcripts for reference, so she exports them beforehand, searching by the channel's agent ID because that is how transcripts name it.

With Claude turned off in the channel, she sends the Remove Slack Channel request for `slch_011CZkZmRt4vNq8sHbYw2KdX` and receives:

```json
{
  "type": "slack_channel_deleted",
  "slack_channel_id": "slch_011CZkZmRt4vNq8sHbYw2KdX",
  "id": "slch_011CZkZmRt4vNq8sHbYw2KdX"
}
```

The `type` confirms the removal, and the same `slch_` ID appears in the two remaining fields. In Slack, the team's channel and its message history look exactly as they did before.